**Q: I run our LLM gateway. We forward the beta header already. Is that all Claude Code needs on the request side for auto mode's server-side checks?**

The header alone isn't enough. For the server to check auto mode actions such as shell commands and network requests, your gateway has to forward both the `anthropic-beta` header and the `safeguards` body field unchanged, because the two travel as a pair.

The Amazon Bedrock InvokeModel format differs in one respect: there the gateway forwards the `anthropic_beta` body field in place of the header.

Responses have a requirement too. The gateway keeps the `safeguard_results` field so that the checks' results reach Claude Code.